`/privacy-legal:customize`, a skill in Anthropic's claude-for-legal repository for editing a privacy practice profile, instructs Claude to start by reading two files, the plugin config and the shared company profile one level up:

```
~/.claude/plugins/config/claude-for-legal/privacy-legal/CLAUDE.md
~/.claude/plugins/config/claude-for-legal/company-profile.md
```

If the plugin config is missing or still holds `[PLACEHOLDER]` values, the skill has Claude say: "You haven't run setup yet. Run `/privacy-legal:cold-start-interview` first — customize is for adjusting a profile you already have."